**Q: A Claude Security patch note lists an attack path as set aside. Am I right that the patch doesn't deal with that path?**

Yes. In the Claude Security plugin for Claude Code, the `F<n>.md` note for a finding marks a set-aside path as not addressed there.

The note lists the attack paths reported by the fresh reviewer, the agent that challenges the diff, and places each under its kind. The kinds are `opened` (by the change), `still_reachable` (the finding's exploit, by another route) and `set_aside` (for example, pre-existing and unrelated to the finding). This list is not limited to findings that earned a patch: notes for both written and declined units include the paths the reviewer reported.